**Body or header: where a secret is substituted**

An outbound request offers two places in which an environment-variable vault credential's placeholder may be substituted: the request body and the request header values. The Anthropic Terraform provider (public beta) reports each place with its own Boolean, named `body` and `header` respectively. In the `anthropic_beta_vault_credentials` data source, the pair lives under `items.auth.environment_variable.injection_location`.

```text
injection_location
  body    (Boolean)
  header  (Boolean)
```